Allow entries added to a Claude Tag Bundle without a `methods` list default to `GET`, `HEAD` and `OPTIONS`, which can break requests that only the environment's network access setting was permitting. Take this body for `POST /domains` in the Claude Tag API (beta, Claude Enterprise only):

```json
{
  "match": {"hosts": ["api.example.com"]},
  "action": {"type": "allow"}
}
```

In an Anthropic-hosted environment, Agent Proxy then refuses a `POST` request to `api.example.com`, unless another allow entry or a Bundle credential matches that request.